**Whose name is on code requested in a Slack channel**

A developer who asks `@Claude` for a code change in a Slack channel won't be the author of that work after the move to Claude Tag. The earlier Claude in Slack acted as each person through a linked claude.ai account, but Claude Tag has a single agent identity with org-level service credentials. In channels, authorship of code work goes to the Claude GitHub App. An admin must set up GitHub access first, since repositories from users' linked accounts aren't carried over.